**My understanding is that Claude skills are picky about naming: kebab-case folder, exact file name and so on. Is that accurate?**

Yes. The development checklist in Anthropic's Complete Guide to Building Skills for Claude is specific on format. The skill's folder is named in kebab-case, and it holds a file spelled exactly SKILL.md. That file's YAML frontmatter needs --- delimiters. The name field is kebab-case too, with no spaces and no capitals. The description has to cover both WHAT the skill does and WHEN to use it. XML tags (< >) must not appear anywhere. The guide's template shows the expected shape:

```yaml
---
name: skill-name-in-kebab-case
description: What it does and when to use it. Include specific trigger phrases.
---
```